Each Monday, a bike shop chain receives a competitor price report from an agent. The marketing analyst who set it up moved to another company a month ago and lost all Google Cloud access, but the reports still come, and nobody reads them.

The report is a scheduled deployment, a beta feature of Claude Managed Agents, here running through Claude Models on Google Cloud (Anthropic managed), the Claude API operated by Anthropic for a Google Cloud project. Access was checked once, when the deployment was created. A deployment doesn't re-check its creator's access on each scheduled run, so revoking the analyst's access had no effect on the schedule.

To stop it, someone has to act on the deployment itself: pause it, update it or archive it. Further changes to the former analyst's Google Cloud access won't end the Monday runs.